**Troubleshooting: a Managed Agents session update is refused**

*Applies to:* Claude Managed Agents (beta, header `anthropic-beta: managed-agents-2026-04-01`), operation UpdateSession, `POST /v1/sessions/{session_id}`.

UpdateSession accepts a short list of changes: the session's `metadata` and `title`, its `agent.tools` and `agent.mcp_servers`, or its `budget`, which is the cap on the session's cost. When an update fails, compare the request body with the conditions below.

**The body contains `vault_ids`.** This field is create-only, and UpdateSession rejects it. Pass the vault IDs to `POST /v1/sessions` when the session is created, and drop the field from update requests.

**The body changes `agent.tools` or `agent.mcp_servers` while the session is busy.** These two fields can be updated only when the session is `idle`. Wait for that status and send the request again. The change is a session-local override, so don't expect it to show up on the saved agent.

**The new `budget` is too low.** Lowering a cap is allowed, and so is raising it, but the new value has to exceed the list cost that the session has consumed so far. Choose a value above that amount. Budget amounts are in cents, so "500" means $5.

**The session has no `budget` to change.** A budget can never be added after creation. The same dead end follows a removal: setting `budget` to `null` removes the cap, and that step is one-way. If a cap is needed, create a new session and set the budget at create time.